**If I call `setMcpServers()` again with a server I already passed, does it reconnect?**

That depends on whether its config changed. These rules apply to stdio, HTTP and SSE servers in the TypeScript Agent SDK, outside a cloud session.

When an earlier `setMcpServers()` call added the server and you name it again with an identical config, it keeps its connection and tools, and the result lists it in neither `added` nor `removed`. Passing a changed config makes Claude Code reconnect the server with the new config, and it shows up in `added` but not in `removed`. For a server that no earlier call added, Claude Code adds it and lists it in `added`, or lists it in `errors` if it refuses the server.